**Q: I get the idea of agents working side by side, but what does it look like in practice? Would something like code review count?**

Code review is one of Anthropic's own examples. In its March 2026 article on workflow patterns for AI agents, it describes parallel code review as multiple agents examining different vulnerability categories. A second example is automating evaluations, with each agent checking different quality metrics. Anthropic also calls document analysis a strong use case: extraction of key themes, sentiment analysis, and factual verification run in parallel, and the insights are then combined. All three fit its definition of a parallel workflow, where agents execute independent tasks simultaneously and their results are merged.